**`TextContent` fallback required by SEP-2106**

A `TextContent` block is the text part of a Model Context Protocol (MCP) tool result. SEP-2106, the Final proposal created 2026-01-06, gives it a compatibility job: a server that returns an array or a primitive in `structuredContent` MUST also emit a `TextContent` block containing the serialized JSON. Older clients that do not understand non-object `structuredContent` can then fall back to the text.

```json
{
  "content": [{ "type": "text", "text": "[1, 2, 3]" }],
  "structuredContent": [1, 2, 3]
}
```